An off-the-shelf digital-signage player in a museum lobby can fetch text from a web address and attach one fixed header. The developer wants it to show exhibit blurbs written by Claude, but the player has no way to compute AWS signatures.

A bearer token fits this case. It lets software call Claude in Amazon Bedrock (`bedrock-mantle`) without signing requests with AWS credentials. In AWS's own terminology the token is an Amazon Bedrock API key. In a direct HTTP request it goes in the `x-api-key` header or is sent like this:

```
Authorization: Bearer <token>
```

The inability to sign is what justifies the choice. AWS recommends signing with temporary AWS credentials whenever possible, so bearer tokens rank last among the three authentication paths, behind the Bedrock service role and IAM assumed roles. Lifetime matters too: short-term tokens last up to 12 hours, and AWS recommends long-term tokens only for exploration.